A product engineer at a tour operator is reading through message names for an embedded Zoom phone and thinks she has found duplicates. Looking up a contact seems to be listed twice, and so does matching one.

The names are not duplicates. In the Smart Embed Event Contract, a reference file in the phone skill of the Zoom plugin for Claude, contact search and contact match each appear once among the emitted event types and once among the initialization and command messages:

```
Emitted events:    zp-contact-search-event     zp-contact-match-event
Command messages:  zp-contact-search-response  zp-contact-match-response
```

The suffix tells her which list a name belongs to. Names ending in `-event` are emitted by Zoom Smart Embed, and these two `-response` names are command messages. She should keep all four names in her code as distinct values rather than merging each pair.